Separate API keys for data scientists, developer access for engineers and limited access for a support team's customer tools may not carry over unchanged from one Claude deployment to another. Such plans depend on workspace roles and API keys, and two platforms handle those differently: Claude Models on Google Cloud (Anthropic managed) and Claude Platform on AWS. Check the access rules for these cloud platforms first, then design the workspaces.